Lena maintains a long-running research agent and has configured the Claude API to manage its context across requests, for example whether old function results get cleared. Her manager asks how large the conversation was before any of that was applied.

The beta token counting endpoint, `POST /v1/messages/count_tokens`, reports it. Lena includes her `context_management` configuration in the request body. The response has its own `context_management` field, a `BetaCountTokensContextManagementResponse` or null, with information about context management applied to the message. Inside it, `original_input_tokens` is a number giving the original token count before context management was applied.

She can log that value beside `input_tokens`, the total across messages, system prompt, and tools. Since the `context_management` field can be null, her code checks for null before it reads `original_input_tokens`.